**Netomi and the Agentic Digital Experience**

Netomi is a medium-sized software company in North America that builds the AI large enterprises use to help their customers online. It builds on the Claude Platform. For years its work meant the chat assistant on an airline's or a retailer's website, a feature that reaches only a small share of the people who visit.

The company's newer product, ADX Studio, widens that scope from the chat window to the whole site. ADX stands for Agentic Digital Experience. With ADX Studio, a brand's entire website can adapt to each customer as they browse while staying inside the brand's policies. Puneet Mehta, Founder and CEO of Netomi, presents ADX as a new category and divides the roles this way: "the enterprise sets the direction, and the experience takes shape around each customer as they explore."

The enterprise sets that direction through Cortex, the Claude-powered interface in ADX Studio. A digital team writes out its business objectives in natural language, and Claude reasons through them against the brand's products, policies and competing priorities. Before anything goes live, the team can simulate how the experience would unfold for customers in different circumstances.

Anthropic's customer story on Netomi gives two headline results, one for speed and one for cost. The digital experience adapts to each customer's activity in under a second as they browse. Adapting a full website in real time costs less than 10% of what it would cost to run every interaction through a frontier model live.